Midway through long sessions, a spreadsheet-cleanup agent built on Claude Fable 5.1 starts failing with an error containing `bound to a different conversation`. The developer traces it to a helper that, to save space, shortens old tool results and rewords earlier reminders each time it rebuilds the `messages` array.

That helper edits earlier turns between requests, and on Claude Fable 5.1 the remedy is an append-only conversation history: new messages go on the end, and nothing already sent is changed. Deleting or rewriting an earlier entry invalidates the thinking blocks that came after it.

In practice, the agent sends each assistant turn back exactly as the API returned it, adds the next user turn with the tool results, and leaves every prior entry untouched. The same advice applies to any harness that edits earlier turns, even one that has not shown the error.